**Q: `srt-win profile grant` failed with `profile_grant_blocked_by_session`. Why?**

A sandbox session or command of yours was running. Anthropic Sandbox Runtime (srt) writes, refreshes and removes the Windows profile read grant only while none is, so that a session's view of your profile is fixed from its start to its end. While one runs, `grantWindowsProfileRead()` (`srt-win profile grant`), `srt-win profile forget` and uninstall write nothing and fail with `profile_grant_blocked_by_session` or `kept_grants_in_use`. Both refusals name the processes involved and say for each whether it is a session or command, holds a session grant or deny, or runs on a kept write root. Close the running sessions and try again.